One response from the Anthropic API may contain several rounds of code followed by results. This happens when Claude develops an analysis step by step, running Python repeatedly instead of only once. The output of the runs is captured, and Claude's final answer rests on its interpretation of that output. Repeated runs of this kind, in one response or across a conversation, are a characteristic of the code execution tool.